**Decision Guide: Does Claude's Open Targets Connector Fit Your Work?**

The Open Targets connector opens the Open Targets Platform to Claude so that users can find therapeutic drug targets and prioritize them on the basis of disease associations. Its benefit is speed when exploring supporting data, ranking targets and judging how a target relates to a disease. Match your role against the cases below.

| Your role | What the connector helps with |
|---|---|
| Target discovery scientist | Identifying novel therapeutic targets |
| Research director, team or project lead, portfolio manager | Strategic decision-making and portfolio management |
| Academic researcher at any level | Contrasting your own data with existing data |
| Bioinformatician, data engineer, machine learning engineer, R&D IT team | Integrating Open Targets data with proprietary datasets, building internal data platforms and solutions, training models on biological data |

For an academic, a typical case begins with a list of targets that the lab has generated. The researcher uses the connector to view the association evidence and the prioritization analyses for the targets on that list.

**Does it matter whether the work is commercial?**

The data can be used in either setting. Platform data reached through the connector is available for both academic and commercial use. The Open Targets Platform carries the CC0 1.0 mark, a public domain dedication that lets downstream users consume the data without restriction. The Open Targets Platform licensing documentation gives more information.

The connector's code falls under separate terms: it is licensed with Apache 2.0. CC0 1.0 therefore describes the data, and Apache 2.0 describes the software that connects Claude to it.